A developer at a small startup raises the version number of one third-party library while working on Anthropic's Java client. She touched no code, yet the build now fails, and she wants to know what objected.

The cause is dependency locking. In the anthropics/anthropic-sdk-java repository, every module, and `buildSrc` as well, pins its resolved dependency graph to a checked-in `gradle.lockfile`, a file that records what the dependencies resolved to. Locking runs in strict mode, so the build fails if a configuration is resolved without matching lock state. CONTRIBUTING.md names two examples of when this happens: after adding a dependency, and after bumping a version in `gradle/libs.versions.toml`. Her edit was the second kind, so the lockfiles no longer match and have to be regenerated with `./scripts/lock`.